A language student named Kofi has a tile on his iPhone that asks Claude for a new Portuguese practice sentence whenever he taps its button. During a long train ride, it started saying "Daily limit reached."

Kofi hit the cap for custom Home Screen widgets, which Claude for iOS builds in a chat and which are in beta on the Pro, Max, and Ultra plans. Each widget can ask Claude 30 times a day on each device, and after that it can show this message. The count is per widget and per device.

His plan's usage limits are a second, separate thing to watch. Every answer the widget gets from Claude counts toward them. Making a widget counts too, and so does changing one, such as asking Claude to redesign the practice tile.